What has to change in an ordinary request so that Claude condenses the chat? A developer of a vegetable-garden planner asks this after a season's worth of talk about beds and sowing dates has piled up.

Two additions turn it into an on-demand compaction request, a beta feature of the Claude API that returns a summary of the conversation. The body, which carries the conversation in its current state, gains a `compaction` parameter, and the request is sent with the `compact-2026-09-04` beta header.

```json
{
  "model": "claude-opus-5-6",
  "max_tokens": 16000,
  "messages": [
    {"role": "user", "content": "Plan four raised beds for spring."},
    {"role": "assistant", "content": "Start with peas, lettuce, carrots and onions."}
  ],
  "compaction": {"type": "summarize"}
}
```

Some fields must stay out of this request: `context_management` cannot be combined with it, and the API rejects `stop_sequences`, `output_config.format` and a `tool_choice` of type `any` or `tool`.